Deleting files in a folder, attaching another folder to a task, saving a skill, and creating, changing, running, or deleting a scheduled task all reach outside the current task, and Claude Desktop on 3P has Claude ask the user before each. Certain sites in the built-in browser bring a prompt as well, as do sites in Claude in Chrome that Anthropic rates as high-risk. On versions earlier than 20.24353.0, other Claude in Chrome sites can also prompt. All of these prompts remain even in **Skip all approvals** mode (bypass permissions mode), which otherwise lets Claude act without asking.